**Q: Which agreements cover the Sana from Workday plugin for Claude?**

Two Workday agreements are named in the plugin's Claude marketplace listing. Use of Sana from Workday, the plugin for getting answers and taking action in Workday from within Claude, is subject to the customer's Workday Universal Main Subscription Agreement, abbreviated UMSA, and to the End-User License Agreement. The listing refers to the first as "your" UMSA, meaning the customer's own agreement with Workday. For the End-User License Agreement, it gives this address: https://www.workday.com/en-us/legal/end-user-agreement.html.